Before incorporating a company in France, a founder may want to know whether the intended name is already in use. The French listing text for one Claude plugin puts it this way: "vérifiez si un nom d'entreprise est déjà pris avant d'immatriculer". That check, whether a company name is already taken ahead of registration, is offered by Contract-Factory — Sociétés & SIREN, which draws on the Registre National des Entreprises (RNE).